Ocean Depths opens the list of 10 pre-set themes in theme-factory, a styling skill in Anthropic's anthropics/skills repository, which describes it as a professional and calming maritime theme. The next four have short descriptions too: Sunset Boulevard is warm and vibrant sunset colors, Forest Canopy is natural and grounded earth tones, Modern Minimalist is clean and contemporary grayscale, and Golden Hour is a rich and warm autumnal palette.